**Q: Of all the places a robotics startup could begin, why did Gambit Robotics go for the kitchen?**

The co-founders, Nicole Maffeo and Eliot Horowitz, chose the kitchen because it cuts across demographics, cultures and income levels. According to Anthropic's case study on Gambit Robotics, that breadth matters in two ways. It makes the kitchen a good environment for training models, and it makes cooking a problem worth solving for nearly everyone. The case study also calls cooking a daily task that is easy to underestimate, since following a recipe with busy hands and timing multiple dishes are both hard. Gambit's product is a Claude-powered device that guides home cooks through recipes in real time.